**Q: Plenty of our people already connected to a managed MCP server by hand. If I turn on "Auto-connect with your identity provider" in Claude Desktop, do they just keep their current account?**

Not in Claude Desktop 20.24353.0 or later. With the switch (`oauth.enterpriseManaged`) on, the app moves a user who signed in with a click to the account that your identity provider names, and that can be a different account. It attempts the move after the user starts the app, signs in to the app, or opens the list of connectors, unless the server is in use. When the move doesn't work, the user remains connected with their own account and Claude Desktop offers **Reconnect**. Earlier versions leave the user's own sign-in in place while it lasts.